A customer-support widget parses Claude's streamed output by hand. It marks the reply finished as soon as the first chunk of content closes, so later content and the reason for stopping are lost.

A Claude Messages API stream, enabled with `"stream": true`, follows a defined flow of server-sent events:

1. `message_start` contains a `Message` object whose `content` is empty.
2. A series of content blocks follows. Each has a `content_block_start`, one or more `content_block_delta` events, and a `content_block_stop`.
3. One or more `message_delta` events carry top-level changes to the final `Message` object, such as `stop_reason`.
4. A final `message_stop` ends the stream.

The widget mistook `content_block_stop`, which closes one block, for the end of the message. It should read `stop_reason` from `message_delta` and finish the reply at `message_stop`.